**Q: Nowhere in our product do we mention Claude. It just powers a writing helper behind the scenes. Does that make our users' requests something separate from our account?**

No. When your customers use Claude through your product or platform, their requests reach the Claude API under your organization, and this is true even if they never see the name Claude. Those customers are called end customers. Because their traffic arrives under your organization, one end customer's usage can lead to a restriction or ban on all of it. User profiles let Anthropic tell each end customer's traffic apart, so a restriction or ban can apply to one profile instead. To use them, create a profile per end customer and send its ID on every request you make for them.